Choosing how to authenticate to Claude Platform on AWS does not alter the base URL or the format of requests, so the decision depends on the kind of integration. For a script or for development on a local machine, the simpler route is an API key. A team that wants access to fit its existing AWS roles, IAM policies and auditing should pick the primary, enterprise-native method, which is IAM request signing with Signature Version 4 (SigV4).